**If a work order shows up on three rows, the report shouldn't automatically call that three duplicates, should it?**

Right. The `daily-production-report` skill in Anthropic's Claude for Manufacturing plugin counts a duplicate key (mismatch class 8) by the rows that collide at the tab's grain, taken from the query. In its example, WO-88201 has three rows. Two of them, 509 and 480, are both at 07:00 and collide, while the 95 on the 23:00 shift is its own shift. The skill tells Claude to state both numbers: the total rows (three) and the rows that collide (two).